A language school runs large online classes, and its only programmer, Yusuf, must extend the school's Windows app. Teachers want to split students into small groups, exchange messages and files, and show translated on-screen text.

Each request matches an example of complete working code in the `zoom-meeting-sdk-windows` skill, which covers the Zoom Windows Meeting SDK and belongs to the partner-built Zoom plugin for Claude in the GitHub repository anthropics/knowledge-work-plugins:

- `examples/breakout-rooms.md` is a complete guide to breakout rooms. It covers 5 roles and how to create, manage and join rooms.
- `examples/chat.md` shows sending and receiving chat messages, along with rich text, threading and file transfer.
- `examples/captions-transcription.md` covers live transcription and closed captions, including multi-language translation.

The skill says one pattern serves all features, so Yusuf follows the same steps three times: get the controller, implement the event listener, then register and use it.